**Sankey Diagram Maker: showing amounts as flows**

A Sankey diagram shows where something comes from and where it goes. Each flow is drawn as a band, and each band is as wide as the amount it stands for, so a larger amount appears as a wider band and a smaller amount as a narrower one. Sankey Diagram Maker is a plugin that produces this kind of diagram with Claude. Pagespool makes it, and it is listed in the Claude marketplace on claude.com.

The input is numbers. A user gives Claude the figures for the thing to be traced, and the plugin's listing offers three examples: a budget, a job search and the user's energy use. The output is a Sankey diagram that the user can print or put in a presentation.

One of the plugin's components, named sankey-diagram-maker, carries a description of when it applies. It is for use when someone wants to see where something comes from and where it goes, either as a Sankey diagram or as a flow chart of amounts. The description's example is a household budget running from income to spending. In that case the thing being traced is money: income is where it comes from, spending is where it goes, and the width of each band corresponds to the sum involved.